**Session is `idle`, stop reason `requires_action`, custom tool call outstanding. Self-hosted sandbox. Causes?**

There are two to check in Claude Managed Agents, which is in beta.

1. **The call needs your tool confirmation.** The session is waiting for you to confirm the call.
2. **Nothing serves the tool.** No worker (the process you run that claims sessions from your self-hosted environment) and no client handles that custom tool, so no result is produced.

Both causes leave the session `idle` with `requires_action`, so that state alone doesn't tell them apart. See whether the call is awaiting your confirmation, and verify that one of your workers or clients actually serves that particular tool.